**Best practices for presenting examples to Claude**

Best practices for adding examples to a Claude prompt include three points about presentation. Use XML tags, such as `<sample_input>` and `<ideal_output>`, to structure each example clearly. Be explicit about what you are showing Claude. When it is not obvious why an example is good, explain the reason.